Each task given to a Claude-powered spreadsheet-to-slides agent normally takes many requests and several minutes. Its developer expects the occasional dud, a run marked complete with a zero after doing almost nothing, and intends to throw such runs out once he sees the results.

Deciding afterwards is the mistake. Eval hill-climbing, the practice of iterating on a Claude app against a fixed eval, handles these cases with a scrub predicate: a rule that identifies anomalous zeros. An example is an attempt that completed with score 0 while its wall-clock time and request count were far below the task's normal floor.

The predicate is pre-registered, meaning the rule is fixed before any scores exist. He writes it down ahead of the run, applies it as written, and reports two numbers: the raw result with every attempt included and the scrubbed result with the matching zeros removed.